`NotImplementedError` from a Ruby user profile call on Claude Models on Google Cloud (Anthropic managed) points to an outdated SDK. In Go, the matching sign is a client whose only user profile entry point is `client.Beta.UserProfiles`. Both symptoms come from releases older than the same version number, so the check is identical in the two languages: confirm that the installed Ruby or Go SDK is at 2.3.0 or later.